A game studio feeds its Claude Enterprise activity records into a log-search tool, and a developer spots a steady stream of `compliance_api_accessed` entries, one per hour. He was about to add custom logging to an hourly security-check script so that its reads would leave a trail.

The trail already exists. The script calls the Compliance API Security posture endpoint, `GET /v1/compliance/organizations/{organization_id}/security_posture`, which returns the current status of most of an organization's security controls. A request made with a key for the parent organization, or with a key for a single organization on Claude Enterprise, records one `compliance_api_accessed` activity. The condition is that the request passes the key, scope and version checks and has no query parameter.

Since each call reads one organization, a script that reads three linked organizations with a parent key makes three requests and records three activities.